Retry, troubleshoot, or test workspaces: one of these comes next after you validate a customer-managed encryption key (CMEK) that Claude API organization webhooks (beta) flagged. You retry, doing what the message says, when validation fails and its `error` text tells you to try again. You troubleshoot CMEK when it fails with any other text. You test every workspace on the key when it passes, since a single workspace at most was covered. The deciding field is `status`, either `failure` or `success`, from `POST /v1/organizations/external_keys/{external_key_id}/validate`.